**The same assignment logged twice under different names**

A developer logs both the primary stream and one subagent's stream in a Claude Managed Agents (beta) multiagent session, and finds the text of a single delegated task in both logs. Each stream describes the handoff from its own thread's side. The coordinator's primary stream calls it `agent.thread_message_sent`, and the child's stream calls it `agent.thread_message_received`. If the completion check looks for the `_received` event, it will misreport the subagent as done when applied to the child's log.